An engineering firm's assistant discusses a PDF drawing over many turns, loading it from a link on the firm's file server. Drawings get revised, so the developer considers converting that earlier linked block to embedded data halfway through the chat to lock it down.

The conversion would itself break preserved thinking. The Claude API checks that the conversation before each replayed `thinking` block is unchanged, and switching an earlier image or document block away from a `url` source counts as an edit.

The stable source has to be chosen at the start. For content referenced across turns, send it as a `file_id` or as base64 from the first request, and keep it that way. This avoids depending on a link whose bytes might later differ from the first fetch, which the check would report as kind `media_content_changed`.